For a voice agent to take inbound calls, a phone number can be bought for it, and Claude can make that purchase. A short business declaration has to come first, before the number is bought. This ability is described in the Claude marketplace listing for a voice AI platform whose agents make and take phone calls, and it is available through that platform's plugin, Speko.